An auditor reviewing a client's crypto activity asks which chain a transaction ran on, whether it succeeded, and what contract function was called. He wants to know which pieces of data supply those answers.

The `tres-tx-story` skill in the TRES Finance plugin for Claude Code extracts a fixed set of fields from the TRES transaction result. `identifier` is the transaction hash, and `platform` is the blockchain, such as ETHEREUM or SOLANA. `timestamp` gives the date and time, and `success` says whether the transaction succeeded. `decodedFunctionName` is the smart-contract function that was called. `fromAddress` and `toAddress` are the top-level sender and receiver, while `contract.contractName` names the smart contract involved, if any. `classification.activity` together with `.action` forms the TRES classification label. Finally, `children[]` holds the sub-transactions, each an individual token movement.